**What goes in the "Schema" part of a trial protocol? I'm using the template that ships with Anthropic's clinical-trial-protocol skill.**

Section 1.2, Schema, should hold a diagram that gives a quick "snapshot" of the study, with enough detail to convey an overview of the study design. Ideally it is limited to 1 page. That instruction appears in `FDA-Clinical-Protocol-Template.md`, an asset of the `clinical-trial-protocol` skill in Anthropic's `anthropics/healthcare` GitHub repository. The file is a suggested format for Phase 2 and 3 trials funded by the National Institutes of Health (NIH) and run under an FDA Investigational New Drug (IND) or Investigational Device Exemption (IDE) application.